**Repositories missing from the admin panel: first check**

When expected repositories are absent from Claude's admin panel after setting up Code Review for Claude Code, the pull request reviewer for Team and Enterprise plans, troubleshooting begins in GitHub, which controls repository access. An app can be granted every repository or just a selected set. The GitHub organization's settings show which applies under **Installed GitHub Apps**, in the entry for the Claude GitHub App.